**The IBISWorld Plugin for Claude: What It Covers**

IBISWorld is one of the plugins listed in the Claude marketplace on claude.com. Its listing carries an "Add to Claude" link and a one-line summary of what it offers: "Financials, risk data and analysis on 50,000 industries."

The listing describes the role that the plugin gives Claude in a single phrase. It says the plugin turns Claude into "your personal industry analyst," and it attributes that capability to IBISWorld's own coverage, which it puts at thousands of industries and 10 million data points. Two measures of scale therefore appear on the same marketplace page. The count of industries is given as 50,000 in the summary line and as "thousands" in the longer description, while the volume of data is given as 10 million data points.

The kinds of material available through the plugin are named one by one. They are revenue and employment statistics, financial ratios, risk scores, cost structures, trade data and analyst-written insights. The listing ends this series with "other industry statistics," so the named categories are not presented as a complete inventory.

These categories line up with the three nouns in the summary line. Financial ratios fit under financials, risk scores fit under risk data, and analyst-written insights fit under analysis.